**Q: We've done timeouts and call caps, yet our average Claude agent run hasn't budged. Any prompt-level trick? I'd like to quote published numbers to my manager too.**

Stops set above what healthy tasks need rarely move p50 or p90, so that result is expected. Two prompt changes on the Claude API aim at the typical task and not only the slow tail: telling Claude that time matters, and showing it the elapsed time.

Be careful with the numbers. Claude Platform's cost optimization documentation gives the recipe, the placement and the measured effect, but those figures don't carry over if your placement differs from the measured one. In that case, time it on your own workload. Run your eval either way, because pressure to finish can cost quality.